`github_repository_id` is an optional, nullable number on the `claude_code_approvals_org_policy_updated` activity in the Claude Compliance API feed (`GET /v1/compliance/activities`). That activity logs an admin's change to the Claude Approvals policy setting for one GitHub organization. The field holds the numeric GitHub ID of the repository that holds the policy after the update. It is null when the policy is in the GitHub organization's own `claude-config`.

```json
{
  "type": "claude_code_approvals_org_policy_updated",
  "github_repository_id": null
}
```